**QA signed off on user profile attribution because no Claude API requests failed after the rollout. Should I be worried?**

A little, because an absence of errors shows nothing about attribution. The Claude API response doesn't repeat the user profile ID (the end customer's `uprof_` value), so a request that arrived without it can look just as successful as one that carried it. The unmarked request is simply not attributed to anyone.

There are two typical ways the ID goes missing. A code path you overlooked may never set it, or a proxy or gateway between you and the API may drop the `anthropic-user-profile-id` header. Verify separately, for example with a usage report grouped by `user_profile_id` or a test request that uses a malformed ID.